Embedding more than 128 documents with Voyage AI is handled by a loop in the Claude Cookbook's RAG (retrieval augmented generation) guide, dated July 2, 2024. The Python code sets `batch_size = 128`, steps through the texts in increments of that size, and makes one call to the `voyage-2` model per batch. Because each call returns its own list, a second step merges the batches into one flat list of vectors. This logic belongs to the `SummaryIndexedVectorDB` class, and the call repeated for each batch is:

```python
self.client.embed(texts[i : i + batch_size], model="voyage-2").embeddings
```